Fast mode works with both Claude Fable 5.2 and Claude Mythos 5.2 in Messages API requests, on the platforms listed as available for each model. Claude Managed Agents migrations call for a different step: when an agent moves to either model and its `model` object sets `speed: "fast"`, that setting must be removed. Priority Tier is a separate matter, and it doesn't support Claude Fable 5.2 or Claude Mythos 5.2.